**How to prepare a plugin for Claude Code 2.1.323**

Claude Code, Anthropic's agentic coding tool, gained several features for plugin authors in version 2.1.323. The steps below put them in working order.

1. **State the versions you support.** `plugin.json` now accepts `engines["claude-code"]`, which holds a range of Claude Code versions. A plugin outside its stated range is not installed, updated or loaded. Install and update pick the newest version of the plugin that fits.

2. **Validate the plugin.** `claude plugin validate` now type-checks a plugin's TypeScript hooks module. Each finding is a warning, and adding `--strict` makes the command fail on it. For a mod with an `engine.create` hook, validation also shows the `$` nouns that the hook adds, withholds or replaces.

3. **Check the install result.** The result of `claude plugin install --json` includes `unsetOptionCount`, the number of the plugin's `userConfig` options that are not yet set.

4. **Handle a covered prompt.** If your mod draws a pane, the props it is drawn with now include `isPromptCovered`, which tells the pane when a dialog or a field above the prompt covers the prompt.

5. **Run Claude Code and read its warnings.** When a plugin's language server can't start, a warning names the server and what to check. Two other messages added in the same release concern your environment rather than the plugin. One is a start-up warning for Bash allow rules with a `*` in a variable's value, such as `Bash(PORT=* npm run dev)`. The other is a one-time startup notice naming `CLAUDE_CODE_PERFORCE_MODE`, shown when Perforce settings are found and the mode is off.